`search-ads-insights` is a skill in the Windsor.ai for Search Ads plugin for Claude. It reports, ranks, compares and trends search ads performance in Google Ads, Microsoft Ads (Bing Ads) and Yahoo! JAPAN Ads through Windsor.ai. The metrics it works with include spend, clicks, impressions, CTR (click-through rate), CPC (cost per click), conversions, CPA (cost per acquisition) and ROAS (return on ad spend).